**Q: Am I right that setting `geometry_path` during intake in claude-for-manufacturing is purely classification, with no model getting built at that point?**

You are. Classifying is reading the package, and it never builds anything. `geometry_path` is a required line-item field on the claude-for-manufacturing intake form that records how the shape of the part reaches the estimate. It takes one of five values: `C2`, `C1`, `B`, `A` or `none`. The value is chosen per line from what the customer's RFQ (request for quote) package actually holds, because it decides what the `rfq-to-quote` skill can do later at its design step. A line is never relabelled to a path it is not.